"Step 2: Launch a pilot" is Chapter 03 of Anthropic's Enterprise AI Transformation Guide. It opens with the claim that successful AI pilots deliver quick wins while building organizational capability. Three pieces of advice follow from that claim: choose projects carefully, showcase cross-functional potential, and learn rigorously from every experiment.